A product lead at a small startup is scoping an internal agent project that will take a few months to finish. She has to decide whether to design around what models handle this week or aim further out. Ramp CTO Rahul Sengottuvelu described Ramp's choice in his Office Hours conversation with Boris Cherny, creator of Claude Code at Anthropic: "we've tried to build for what comes 3 to 6 months down the line." His reason was timing. Sometimes, when a team is playing catch-up and building for what is available today, "it might already be too late by the time you ship." He presented this as something Ramp had tried to do, and as a risk that might occur, not a certainty. Applied to her project, the lead would set the design target at what she expects models to do 3 to 6 months out.